Ending an async tool call on the Claude Messages API means writing a `failed` result for a call whose latest result says `running`. When it gets sent depends on the situation. If the application has stopped work on the conversation, no request is needed: the result is stored in `messages` and takes effect whenever the conversation is next sent. If the conversation continues and just one call should end, the result goes in the next request. Separate handling applies when the last response has a server tool call or an MCP connector call with no result.